Automatic image resizing is the Claude Messages API's default treatment of an image that exceeds the model's edge or token limit: the image is scaled down and the request continues. It has boundaries. An image block that sets `"transformations": {"oversized_image": "error"}` is rejected when it would need resizing. An image beyond the API's request limits fails with a validation error whatever the setting. Screenshots and zoom images returned in a `tool_result` to the computer use and browser use toolsets are also rejected when oversized.

```json
{
  "type": "image",
  "source": { "type": "base64", "media_type": "image/png", "data": "..." },
  "transformations": { "oversized_image": "error" }
}
```